Time remaining on a monthly Claude Team subscription is not forfeited when the team changes to annual billing. If an Owner or Primary Owner confirms the switch while the monthly plan still has time left, the annual Team plan begins right away, and the leftover portion of the old plan comes back as a credit for unused time.